**I've used Claude Science on my personal Pro account, and I want to report a bug from Claude Code. What actually gets sent?**

Two things: your report and the entire current conversation. At the Claude Code prompt, you submit feedback with either of these commands:

```
/feedback
/bug
```

Both send the report together with the whole conversation you're in to Anthropic, which uses them for future improvements to its products and safety models. These terms apply if you've used Claude Science with your personal account and that account is on a Pro, Max, or Ultra plan, so your Pro account is covered. Anthropic's privacy article "How long do you store my data?" explains how long feedback is kept.